**Works in the `ant` CLI, returns `404` in cURL: Claude Tag API**

An operation may succeed through `ant beta:organization:claude-tag` or an SDK and then answer `404` when rewritten as a raw HTTP call. One cause to check is a header that the CLI and SDKs were adding automatically: they supply both `anthropic-version` and `anthropic-beta`. The Claude Tag API (beta, Claude Enterprise only) treats any request lacking the beta header as if the endpoint didn't exist. The line the raw call needs is `anthropic-beta: experimental-claude-tag-2026-10-21`, on every request.